Every night, a job at a farm-equipment dealer compares today's list of Claude Enterprise security results with yesterday's and emails the differences under the subject "Settings edited." This morning one control flipped, yet no administrator had changed anything.

The subject line rests on a wrong assumption. The job reads the Compliance API's Security posture endpoint, `GET /v1/compliance/organizations/{organization_id}/security_posture`, which evaluates each control again on every call. A result can change with no setting changed, for example when an end date comes or when Anthropic changes a recommended value.

A more accurate subject is "Results changed." For each differing control `id`, the email can print both days' `status`, `rating`, `current_value`, `desired_state` and `attestation` side by side, so the reader can look for the cause. The endpoint stores no result, so the job must keep yesterday's response itself.